**The allowlist update returned successfully. How long until it's live?**

Allow up to 15 minutes. A change to a Claude organization's IP allowlist made through the beta Admin API (header `anthropic-beta: admin-ip-allowlist-2026-10-22`) can take that long to reach your traffic, and the delay covers removals as well as additions. A newly added range may still be blocked during that time, and a removed one may still get through. In Claude Enterprise, some connections take longer than 15 minutes.

Keep an eye on your applications for 403 responses while the change applies. If an address turns out to be missing, add it with another write that sends the full list, because each write replaces all of the ranges.